**Expecting the tool to update its own keys**

An esports tournament organizer runs Anthropic's log-checking tool nightly and assumes it downloads fresh signing keys each time, so upgrades sit at the bottom of the backlog.

That assumption is wrong. `axt-verify`, the verifier for the beta Access Transparency transparency log, never reads a key from the API. Every release has its keys built in. If the installed release does not carry the key in use, the run fails with exit status `1`, and the failure clears after you run the matching release.

The timing is fixed when a new key replaces the ECDSA key. Anthropic publishes the `axt-verify` release carrying the new key on the switch date, the same date it starts signing with that key. Schedule the upgrade for the switch date itself, which means moving it out of the backlog and onto the calendar.